The working folder in Claude Cowork is a folder on the user's machine that Claude reads from and writes back to. For regulatory analysis, setup has two steps. First, put the regulation PDF, the product descriptions and the current policies in one folder. Second, choose Add folder in the Claude desktop app and select it. Claude then reads those files and saves the applicability brief and the action table to the same folder.